Rafael keeps a history of Claude project activity per team for an engineering company, joined on team name. After a reorganization deleted one team, its rows came back with an empty name and his join broke.

In the Claude API's beta Get Chat Project Usage endpoint, `GET /v1/organizations/analytics/apps/chat/projects` (Claude Enterprise plan, key with `read:analytics`), `rbac_group_name` is only a display name for an RBAC (role-based access control) group. It is null if the group has been deleted or its name could not be resolved. The tagged `rbac_group_id` (`rbac_group_...`) remains the stable key, so Rafael should join on that.

His loader also needs to know when these fields exist. A row includes `rbac_group_id` only when the request sent `group_by[]=rbac_group_id`, and `user_id` only when it sent `group_by[]=user_id`. Ungrouped requests carry neither field.